Fatima inherited a trace collector setup from a colleague who left. The collector expects an access token in a request header, and she hopes to recover that token from the Claude API's record of the endpoint.

She can't get it that way. A telemetry destination, the Claude API's registered OpenTelemetry endpoint, accepts request headers through the optional `headers` body parameter and sends them with every delivery. The response, however, lists them only by name, in `header_names`, an array of strings:

```json
"header_names": [
  "string"
]
```

Header values are write-only and are never returned. Even `last_error` under `delivery_health.traces` never contains a header value. Fatima can confirm which headers are registered, but the token itself has to come from her own records. An update that sets a header value always changes `updated_at`, even if the value is identical.